**Commits that look like the hosted ones**

Priya runs infrastructure for a logistics company that is moving its Claude Code cloud sessions onto its own servers. She wants commits from those sessions to carry the same author as Anthropic-hosted sessions, without maintaining a git config by hand.

Her setup is a Claude Code self-hosted environment (public beta on Team and Enterprise plans), where a runner process inside her network executes the sessions. A runner configures no git identity by default. Starting it with `--configure-git`, or setting `SELF_HOSTED_RUNNER_CONFIGURE_GIT=1`, makes it write global git config at startup, including:

```
user.name = Claude
user.email = noreply@anthropic.com
```

These values match Anthropic-hosted sessions. The flag leaves push credentials unconfigured, so Priya still has to provide those in the runner image.